The head of research at a pension fund manages her team's shared relationship with Rystad Energy. A portfolio analyst wants to let Claude work with the team's Rystad access, and she asks whether Claude could end up changing anything in the account.

Through the Ask Analytics connector it cannot. Ask Analytics, which links Claude to Rystad Energy's analytics library, is read-only and never modifies data in the user's Rystad account. Its work consists of retrieval: it finds relevant documents by query and returns their key content and metadata, and it reports when the library was last synced. Its two tools are `get_latest_sync_date` and `get_relevant_documents`. The analyst signs in with existing Rystad credentials, under an active subscription that has the Ask Analytics entitlement.